# Memo to the finance team: what a Claude batch job costs, by model

Our bulk jobs run on the Claude Batch API, which handles large volumes of requests asynchronously at a 50 percent discount on input and output tokens. When a job also uses prompt caching (reuse of previously processed prompt content), the caching multipliers stack with that discount.

To make the models comparable, the last column prices a job of 10 million input tokens and 1 million output tokens without caching. MTok means million tokens.

| Claude models | Input / MTok | Output / MTok | Sample job |
| --- | --- | --- | --- |
| Haiku 5.5, prompts up to 100,000 tokens | $0.05 | $0.25 | $0.75 |
| Haiku 5.5, prompts over 100,000 tokens | $0.25 | $1.25 | $3.75 |
| Haiku 4.5 | $0.50 | $2.50 | $7.50 |
| Sonnet 5.6, 5.5, 5 | $1 | $5 | $15 |
| Sonnet 4.6 | $1.50 | $7.50 | $22.50 |
| Opus 5.6, 5.5 | $2 | $10 | $30 |
| Opus 5, 4.8, 4.7, 4.6, 4.5 | $2.50 | $12.50 | $37.50 |
| Fable 5.2, Mythos 5.2 | $4 | $20 | $60 |
| Fable 5.1, Fable 5, Mythos 5.1, Mythos 5 | $5 | $25 | $75 |

The Mythos models have limited availability. Only organizations verified through an Anthropic verification program, such as the Cyber Verification Program, can use them.

Four retired models keep a listed batch rate and may be found on other cloud platforms. Claude Opus 4.1 and Opus 4 are listed at $7.50 input and $37.50 output, and Claude Sonnet 4.5 and Sonnet 4 at $1.50 and $7.50. Claude Models on Google Cloud (Google managed) still carries Opus 4.1, Opus 4 and Sonnet 4. Bedrock carries Opus 4.1, and Sonnet 4.5 remains on Amazon Bedrock (`bedrock-runtime`).